**`rbac_group_id` and `rbac_group_name` in Get Plugin Usage**

`rbac_group_id` is the tagged RBAC group identifier on rows from the Claude API's Get Plugin Usage endpoint (`/v1/organizations/analytics/plugins`). It has the form `rbac_group_...`, matching the spelling in the spend-limits API, and is present only when the request grouped by `rbac_group_id`. Alongside it, `rbac_group_name` gives the group's display name when name resolution is available. That name is null if the group has been deleted or could not be resolved, and `rbac_group_id` remains the stable key.